An engineering director suspects her teams are losing time somewhere, but the evidence is spread across ticketing, code hosting, roadmap and incident tools. Nobody has the hours to pull it all together.

Larisa Cavallaro, AI Automation Engineer at Zapier, tackled this problem with Claude Cowork, as she recounted in Anthropic's Zapier Q&A. She connected Cowork to Zapier's employee org database, Slack channels, team documentation and Jira, then asked it to identify operational bottlenecks across engineering. In one Cowork session, Claude ran 15 SQL queries that synthesized live data from six engineering systems: GitLab, Jira, Productboard, OpsLevel, Jellyfish and incident tracking. All six were centralized in a Databricks warehouse that, she said, now connects 11 source systems across Zapier's entire organization. Cavallaro noted that the underlying data was rich enough to support increasingly granular follow-up questions.